SEP-2207, the Model Context Protocol (MCP) proposal on refresh tokens created on 2026-02-04, was motivated in part by client behavior at that time. Major MCP clients, including Cursor, Claude and VS Code, were not explicitly asking for refresh tokens through the `offline_access` scope, which lets a client request one from an Authorization Server. The reason was uncertainty: they did not know whether the Authorization Server supported, expected or required the scope. The proposal is a Final historical record, so it does not reflect later changes.